**How many tokens does just listing the bash tool in my Claude API request cost?**

The count depends on the model. Adding the bash tool definition to a Messages API request adds 325 input tokens on Claude 4.7 and later models and on Claude Mythos Preview. On Claude 4.6 and earlier models, the same definition adds 244 input tokens. The bash tool is Anthropic's client-side tool through which Claude requests shell commands that your application runs, and you declare it like this:

```python
tools=[{"type": "bash_20250124", "name": "bash"}]
```

If you move from a 4.6 model to a 4.7 or later model, expect the definition to account for 81 more input tokens per request.